**A teammate's worker sent its environment key to `api.anthropic.com` rather than to our self-hosted Claude Managed Agents server. They've fixed their shell. Can we keep the key?**

No, replace it. When a worker has sent its environment key to `api.anthropic.com`, that key should be replaced, and correcting the shell afterward doesn't change that it was sent. An `admin` or the server API key creates environment keys.

This can happen when `ANTHROPIC_BASE_URL` isn't set. The `ant beta:worker` commands ignore `--profile`, so passing `--profile cma-server` doesn't steer them to your server. Before starting the worker with the new key, have your teammate set the variable to the URL they logged in with, and repeat it in any new terminal:

```bash
export ANTHROPIC_BASE_URL=https://cma.example.com
```